Quickchat AI is a Claude marketplace plugin that builds a customer support AI Agent from a website and also lets the user improve it afterwards. Its listing names four things that can be improved without leaving Claude: the agent's knowledge, its settings, its AI Actions and its Procedures. The last two appear capitalized in the listing as named parts of the agent.